**Agents, sessions and events: reading the URL map**

The core of the Claude Managed Agents API (beta; requests send `anthropic-beta: managed-agents-2026-04-01`) is laid out in three groups of paths. An agent is a saved configuration, a session is created from an agent, and events live under a session.

Agents and sessions each have six endpoints, and five of them line up:

| Action | Agents | Sessions |
| --- | --- | --- |
| List | `GET /v1/agents` | `GET /v1/sessions` (paginated) |
| Create | `POST /v1/agents` | `POST /v1/sessions` |
| Get | `GET /v1/agents/{agent_id}` | `GET /v1/sessions/{session_id}` |
| Update | `POST /v1/agents/{agent_id}` | `POST /v1/sessions/{session_id}` |
| Archive | `POST /v1/agents/{agent_id}/archive` | `POST /v1/sessions/{session_id}/archive` |

The sixth differs. For agents it is ListAgentVersions, `GET /v1/agents/{agent_id}/versions`. For sessions it is DeleteSession, `DELETE /v1/sessions/{session_id}`. A session can thus be either deleted or archived, whereas an agent cannot be deleted at all.

That leaves ArchiveAgent as the only way to retire an agent, and it is final. The agent turns read-only, sessions that already exist continue, new sessions may not reference it, and no unarchive operation exists.

Events add three endpoints beneath a session. The path `/v1/sessions/{session_id}/events` serves two operations, told apart by the HTTP method: `GET` is ListEvents, a paginated listing used for polling, and `POST` is SendEvents. The third, StreamEvents, is `GET /v1/sessions/{session_id}/events/stream`, which delivers events over server-sent events (SSE).